**`client.organization.plugins.versions` (Anthropic Python SDK)**

`client.organization.plugins.versions` handles the versions of an organization plugin. `create(plugin_id, **params)` POSTs to /v1/organizations/plugins/{plugin_id}/versions and returns `PluginVersion`. `retrieve(version, *, plugin_id, **params)` sends GET /v1/organizations/plugins/{plugin_id}/versions/{version} and also returns `PluginVersion`; here `plugin_id` is keyword-only. `list(plugin_id, **params)` returns `SyncPageCursor[PluginVersion]`. The example uses the Anthropic Python SDK client `client`.

```python
created = client.organization.plugins.versions.create(plugin_id, **params)
fetched = client.organization.plugins.versions.retrieve(
    version, plugin_id=plugin_id
)
```